So that new MCP tools cannot run unapproved, the MCP toolset in Claude Managed Agents starts on `always_ask`, which holds a call until a `user.tool_confirmation` arrives. The prebuilt agent toolset starts on `always_allow` and runs its calls without confirmation. A third option, `auto`, is never a default and has to be chosen explicitly. None of these settings reaches custom tools, since gating those is the developer's job. The settings cover only tools that the server executes, and they are called permission policies.